**Q: In Grafana's `/api/ds/query`, Prometheus and Loki both put the query text in `expr`, correct? What about SQL, Tempo and Graphite?**

Correct, both use `expr`, each with its own query language. The grafana-api skill in Anthropic's claude-tag-plugins repository gives these fields for an entry in the `queries` array of `POST /api/ds/query`:

- `prometheus`: `expr` holds PromQL, with `instant: true` for a point in time or `range: true` for a range query.
- `loki`: `expr` holds LogQL, `queryType` is `range` or `instant`, and `maxLines` is available.
- `postgres`, `mysql` and `mssql`: `rawSql`, with `format` set to `table` or `time_series`.
- `tempo`: `query` holds TraceQL, alongside `queryType`.
- `graphite`: `target`.